**Our suppliers reply however they like. One sends a PDF, another types prices into an email, and a third attaches a spreadsheet. How does the quote skill in Claude for Manufacturing cope with that mess?**

Step 11 of the `supplier-quote-request` skill tells Claude to read each bid into a supplier bid record, whether it arrives as a PDF, an email, a spreadsheet or pasted text. There is one record per response, and every value in it carries a `source_ref` pointing back to where it came from. The governing rule is "Map, never normalise": the record holds what the supplier stated. Claude is not meant to tidy the three replies into matching numbers, so anything a supplier worded differently or left out stays visible as such.